**Two ways to hit a ceiling: spend limits you set and Messages API rate limits**

A Claude API organization can be stopped by money or by throughput, and the two cases look different on the wire.

The money ceiling under your own control is a monthly spend limit. It is configured in the Claude Console at platform.claude.com/spending/spend-limits: find **Monthly spend limit**, click **Adjust limit** or **Set limit**, and enter a value. That value can be no higher than the spend cap of the organization's current usage tier.

Once usage reaches a limit you chose yourself, requests fail with HTTP 400 and the error type `invalid_request_error`. The message opens with `You have reached your specified API usage limits`, or with `You have reached your specified workspace API usage limits` when the limit belongs to a workspace. It also says when access resumes. To get access back earlier, raise the limit or remove it.

The Claude Code workspace is an exception. Its limits are checked separately, so a Claude Code request over that workspace's limit can get a 429 with a `retry-after` header in place of the 400.

Throughput ceilings are the Messages API rate limits. Each model class is measured in three units: requests per minute (RPM), input tokens per minute (ITPM), and output tokens per minute (OTPM). Going over any one of them produces a 429 error that describes which limit was exceeded. If that response includes `retry-after`, the header holds the number of seconds the client should wait before it tries again.